A shipping-rates developer named Tomás worries that testing his MCP server from the shell will turn the version label `1.10` into the number 1.1, or a postal code into an integer. With the MCP Inspector CLI, `--tool-arg key=value` follows the tool's input schema, so the answer depends on what he declared. A property with `"type": "string"` receives the text exactly as he typed it: `zip=10001` arrives as `"10001"` and `version=1.10` arrives as `"1.10"`. A property declared `number`, `integer`, `boolean`, `object` or `array` is parsed as JSON, which is why `count=1` sends `1`. If the value can't be parsed into the declared type, the run is a usage error: it exits `1` and names the offending key.

```bash
mcp-inspector --cli node build/index.js --method tools/call --tool-name mytool \
  --tool-arg zip=10001 --tool-arg version=1.10 --tool-arg count=1
```